**Agent configurations, the session event stream, and scheduled deployments**

Claude Managed Agents (beta) includes three capabilities that go beyond a first session:

- **Agent configurations** are reusable and versioned. An agent consists of the model, system prompt, tools, MCP servers, and skills.
- **The session event stream** lets an application handle events and steer the agent while it runs. A session is a running agent instance within an environment.
- **Scheduled deployments** run an agent on a recurring cron schedule.